A reviewer reads a pull request in which the author typed out, one by one, the field names of a type that comes from the API spec. It works today. The reviewer's worry is the day the spec gains another field and nobody updates the list.

The CLAUDE.md of anthropics/anthropic-sdk-typescript names this as a common mistake: hand-listing generated fields with no tripwire where a missed member would cause a bug. A tripwire is a test that catches the missed member. The condition matters, since a list needs one only where an omission would cause a bug, such as a new field dropped quietly.

The reviewer can point the author to the existing tripwires: the `Record<keyof …, true>` constants in `tests/api-resources/MessageStream.test.ts` and `tests/api-resources/BetaMessageStream.test.ts`, and the file `tests/lib/TracksToolInput.test.ts`.